**Handling sensitive topics in a shared Slack channel**

A result pulled from your own email or calendar can reach channel members who couldn't have opened it themselves, because the automatic screening in Claude Tag ignores whether colleagues share your access and isn't guaranteed to catch everything. When a request using your personal connectors (those on your claude.ai account) touches a sensitive subject, think carefully about what belongs in a shared channel, and don't rely on the sensitive-content check alone. The option that lets you inspect each result ahead of posting is **Allow with review**.